Priya manages a yoga studio and is thinking of building a class booking app by describing it in words. She cannot read code, so she wonders what checking happens when a new AI model comes out for the tool she would rely on.

Lovable, which builds apps from plain-language descriptions, has a standing check. According to Anthropic's case study on the company, every new Claude release goes through the same evaluation Lovable has run from the start. It measures how often the system hits a wall and produces an app that is broken or isn't what the user asked for.

The case study explains why this gate matters: Lovable's users often can't read the code themselves, so they are trusting the output to work. Priya is in that position.